**Q: I've been assuming the dashboard in Anthropic's productivity plugin is just a read-only view, so any changes have to be made in the file. Is that so?**

That assumption is mistaken. The README for the productivity plugin, part of Anthropic's knowledge-work-plugins repository, says: "Edit from the board or the file — they stay in sync." Either place works for making a change.

The dashboard itself is a local HTML file, and it shows two things: a board view of your tasks and a live view of what Claude knows about your workplace. In the README's example workflows, the `/start` command creates it as dashboard.html and opens it in the browser, and it updates automatically after Claude adds new tasks to TASKS.md, the plugin's markdown task list.